Thirty-two is the most skills that a subagent preloads as of Claude Code 2.1.295, and each one is preloaded a single time. If more are listed, the remainder can still be invoked, on the condition that the subagent has the Skill tool. The cap applies to what is listed in the subagent's `skills` field.